**Q: I've heard Lawstronaut keeps its data current and lets you trace results back to the original authority. Does it really claim that?**

Yes. Lawstronaut's listing in the Claude marketplace makes both claims, along with a third about scope. It says the plugin's legal data is continuously updated and stays up to date as the law changes. It describes the jurisdictional coverage as comprehensive, giving a figure of 170+ jurisdictions. On traceability, its words are that "every result is traceable back to its official source." These are the listing's statements about the Lawstronaut MCP, the Model Context Protocol server that the plugin connects Claude to.